# On-Call Runbook: An `ant apply` Job Went Red

Use this runbook when a GitHub Actions job that runs `ant apply --yes .` (`ant` CLI 1.30.0 or later) on the default branch fails. The job manages Claude API resources, and `claude-lock.json` is its record of which resource each file created.

**1. Check for the lockfile commit before rerunning.** A failed apply may still have created resources, and it writes them to the lockfile. The job must therefore push that file to the default branch whatever the outcome. Look for a commit named `Update claude-lock.json [skip ci]`. The commit step skips it when the lockfile didn't change.

**2. If the commit step was skipped,** confirm that it has `if: always()`.

**3. If the push failed,** check whether your rules block direct pushes to the branch. The remedy is to add a GitHub App to the ruleset's bypass list and supply its installation token as `token` in the `actions/checkout` step.

**4. Know what a lost lockfile does to the next run.**

| The earlier run | The next run |
| --- | --- |
| Only created resources | Creates them again, scheduled deployments included |
| Also updated a resource | Refuses to apply |

**5. If the apply was refused over credentials,** compare them with the lockfile's `origin` block. `ant apply` rejects credentials that resolve to a different organization or workspace from the recorded one.

**6. If two runs overlapped,** add `concurrency: ant-apply` to the job. The CLI's own guard covers only one user on one machine with one lockfile.